**Beyond the basic on-demand compaction loop**

On-demand compaction (Claude Messages API, beta `compact-2026-09-04`, select models) starts as a simple loop: request a summary, then continue from it. Two techniques change how the loop runs.

| Technique | Effect |
| --- | --- |
| Compaction that keeps recent turns | The last turns stay word for word |
| Compaction in the background | The conversation continues while the summary is written |

They can be used together. An application that sends thinking blocks back and uses either technique also needs to account for how compaction interacts with preserved thinking.